A button labeled "Open message" is the last unfinished piece of a trust-and-safety panel at a language-exchange app. The developer planned to reuse the secret key that already powers the panel's Claude event list to show the text of a message that was flagged.

That call needs a different kind of credential. In the Compliance API, reading a flagged message uses an access token instead of a key. A Compliance Access Key or an Admin API key is the wrong credential for that operation, even when the same key serves other parts of the panel.

The event list can stay as it is: the Activity Feed at `GET /v1/compliance/activities` accepts any key with the `read:compliance_activities` scope. The button's code path should handle an access token separately from the key sent in `x-api-key`.